An operations engineer caps every Claude run at half an hour. While moving her workflow to Claude Code Action v1.0, she looks for where that limit now belongs. In v0.x it was an input of the action, `timeout_minutes: 30`, listed under `with:`. Version 1.0 deprecates that input in favor of the `timeout-minutes` setting that GitHub Actions itself provides. Two things change: the name is spelled with a hyphen, and the line moves up to the job level, next to `runs-on`, instead of sitting among the action's inputs.

```yaml
jobs:
  claude-task:
    runs-on: ubuntu-latest
    timeout-minutes: 30 # Moved to job level
    steps:
      - uses: anthropics/claude-code-action@v1
        with:
          anthropic_api_key: ${{ secrets.ANTHROPIC_API_KEY }}
```

She removes `timeout_minutes` from the `with:` block once the job carries the 30-minute limit.